`claude setup-token` prints a token that lets someone with a claude.ai subscription sign in to Claude Code on another machine without using the browser there. Run it on a machine where sign-in works:

```bash
claude setup-token
```

Then, on the machine where browser sign-in fails, set the printed token as the `CLAUDE_CODE_OAUTH_TOKEN` environment variable. If you don't use a claude.ai subscription, set the `ANTHROPIC_API_KEY` environment variable to a key from the Claude Console instead.